"Get a user" in Zoom's Users API lists three granular OAuth scopes: `user:read:user`, `user:read:user:admin` and `user:read:user:master`. This trio of unsuffixed, `:admin` and `:master` variants is the pattern for most Users endpoints in the scopes reference of the partner-built Zoom plugin for Claude (anthropics/knowledge-work-plugins). "Update a user" repeats it with `user:update:user`, and "Delete a user" with `user:delete:user`.